The "Review Pattern" is a sample Claude Code slash command in the plugin-dev plugin's command-development skill. It allows the Read tool and git commands, inserts the list of changed files through inline bash execution (an exclamation mark followed by a command in backticks), and directs Claude to review each file against four criteria and give specific feedback per file.

```markdown
---
description: Review code changes
allowed-tools: Read, Bash(git:*)
---

Files changed: !`git diff --name-only`

Review each file for:

1. Code quality and style
2. Potential bugs or issues
3. Test coverage
4. Documentation needs

Provide specific feedback for each file.
```